**Briefing: "Beyond the basics with Claude Code" at Code with Claude San Francisco**

"Beyond the basics with Claude Code" is a session listed for the San Francisco edition of the Code with Claude event. Its page on claude.com gives the subject as "the mechanics that separate basic Claude Code use from real leverage."

The listing names four such mechanics, in this order:

1. **CLAUDE.md.** The listing's phrase is "CLAUDE.md done well," which puts the emphasis on the quality of the file.
2. **MCP.** The second topic is "wiring tools in with MCP." MCP stands for Model Context Protocol, and it appears here as the means of connecting tools to Claude Code.
3. **Skills.** Third comes "packaging team knowledge as skills." In this framing, a skill is the form into which a team puts what it knows.
4. **Auto mode.** The list closes with "using auto mode safely." The word "safely" is part of the topic as the session states it.

Two of the four topics carry a qualifier about how the work is done: CLAUDE.md is to be done well, and auto mode is to be used safely. The other two each pair a mechanism with the thing it handles, which is tools in the case of MCP and team knowledge in the case of skills.